A man phones his mother's home care agency to ask why nobody has arrived, and he realizes that his call is the first the office has heard of it. He wonders how that can happen.

Anthropic's case study on Zingage, which automates care coordination for agencies using Claude, names this as one of the problems agencies faced before Zingage. No-call, no-shows, in which a caregiver neither appears nor phones, often went undetected until a client's family called to ask where the caregiver was. Overnight calls from clients went to voicemail and sat there until morning. Meanwhile, every interaction, schedule change and incident had to be documented correctly in the electronic medical record (EMR) for audit readiness and fraud prevention, and that work fell on staff who were already strained.